**`num_turns: 0` on `task-notification` results**

`num_turns: 0` on an empty `SDKResultMessage` with `origin: { kind: "task-notification" }` is what a TypeScript Agent SDK app sees when Claude Code answers several queued background-task completions in a single turn. Every completion still gets a result of its own with that origin. Those before the last are empty, report `num_turns: 0` and arrive in order. The result for the last completion holds the turn that answers the whole group.